PwC's hour-long Claude Code training moved participants through three outputs, according to partner Ussama Baggili. Within 15 to 20 minutes, people had initial draft RFP (request for proposal) responses ready for their review. Within another 15 to 20 minutes, they had draft functional and technical specs. By the end of the hour, they were posting screenshots in the team chat of the mobile apps they had built with Claude Code.